For plugins from a remote marketplace to be treated as an organization's plugins in Claude Code 2.1.325, managed settings do three things: declare them, enable them, and list them under either `appendPlugins` or `prependPlugins`. Administrators should also note that the release stopped honoring one item, now deprecated and ignored, which is `pluginDigests`.